Signing in to a remote MCP server from a corporate network uses the same network configuration as the rest of Claude Code: the sign-in requests it sends carry your proxy, Certificate Authority, and client certificate variables. Where those values live matters for one command. They belong in the shell, the `~/.claude/settings.json` file, or a managed settings file, and not in project or local settings, when the sign-in happens through `claude mcp login`.